**Exact call for streamed thinking summaries, Python SDK, Opus 5.6**

*Q: Just need known-good arguments. Client, method, model ID, token limit, thinking value.*

Anthropic's example builds an `anthropic.Anthropic()` client and opens the stream with `client.messages.stream(...)`. It passes `claude-opus-5-6` as the model, 16000 as `max_tokens`, and a `thinking` value with two keys: `type` set to `"adaptive"` and `display` set to `"summarized"`.

```python
client = anthropic.Anthropic()

with client.messages.stream(
    model="claude-opus-5-6",
    max_tokens=16000,
    thinking={"type": "adaptive", "display": "summarized"},
    messages=[{"role": "user", "content": "Is 25% off then $15 off cheaper on $120?"}],
) as stream:
    for event in stream:
        print(event.type)
```

The `display` key is what asks for a summary of Claude's thinking. Replace the `print` line with handling for the `thinking_delta` and `text_delta` deltas to show the summary and the answer.